At a museum, an audio-guide tool uses Claude Models on Google Cloud (Anthropic managed). A build pipeline uploads folders of writing instructions for Claude, and curators sometimes change them by hand in the Claude Console. The developer wants to trace changes from both routes.

The folders are Agent Skills, managed through the Skills API. On this platform, auditing Skills API requests means turning on Data Access logs in Cloud Audit Logs, which takes care of the pipeline's calls.

Curator changes need a second record, because Data Access logs can miss actions taken in the Claude Console. For those, the organization turns on the Compliance API and reads its Activity Feed, which records the creation and deletion of Skills and Skill versions. Anything done while the Compliance API is off goes unrecorded there and can't be recovered.